An architecture studio wants its Windows review app to display a client's drawings whenever the client starts showing their screen. The developer, Aisha, knows how to show her own screen but not how to pick up someone else's.

In the Zoom Video SDK for Windows, an app subscribes to a remote user's screen share inside the `onUserShareStatusChanged` callback of its `IZoomVideoSDKDelegate` subclass, the class that receives SDK events. The callback hands over an `IZoomVideoSDKShareAction`, and the subscription is made on that object. The partner-built Zoom plugin in anthropics/knowledge-work-plugins shows it in the guide "SDK Architecture Pattern":

```cpp
void onUserShareStatusChanged(IZoomVideoSDKShareHelper* helper,
                              IZoomVideoSDKUser* user,
                              IZoomVideoSDKShareAction* shareAction) override {
    shareAction->subscribeWithView(shareHwnd, ZoomVideoSDKVideoAspect_Original);
}
```

Helpers such as the share helper control your own streams, so the client's share is reached through `shareAction`.